**Diagnosing a single failure among Claude batch results**

Knowing that a request in a Message Batch failed is only half the diagnosis; the kind of error tells the rest. Anthropic Rust SDK code reading Claude API batch results gets there in two steps inside the `MessageBatchResult::Errored(result)` arm: convert the error, then ask for its kind. The conversion is `anthropic::ErrorEvent::from(&result.error)`, and the method to call on it is `.kind()`.

```rust
MessageBatchResult::Errored(result) => {
    let event = anthropic::ErrorEvent::from(&result.error);
    eprintln!("failed: {:?}", event.kind());
}
```